**Can a chat serve as my backup of a Cowork session?**

*Hi all, I own a Claude Enterprise project in the new projects experience and opened a chat from one of my Cowork sessions. The project is about to be deleted with the Compliance API. I figured the chat is separate, so it stays usable.*

That assumption is unsafe. When Delete project removes a Cowork session from which the project's owner opened a chat, that chat can stop taking messages, and you shouldn't rely on it remaining after the call. Sitting in a different project, or in no project, doesn't shield it, and the delete response won't name it. Have the chat's content exported with Get chat messages before the project is deleted.